**I just added the Design plugin to Claude Cowork and I see slash commands I don't recognize. What do /design-handoff and /research-synthesis actually do?**

Both are skills that ship with the Design plugin. Run /design-handoff when you have a design and need a developer handoff spec generated from it. Run /research-synthesis when you have user research and want it synthesized into themes, insights and recommendations. The plugin's research and structuring skills come already shaped to the section order that most design reviews expect. Treat them as starting points: you can edit /design-handoff with your own feedback so that it follows your team's practices.